Someone building a podcast show-notes generator on Claude tries a different configuration every round and has been guessing what each pass costs from how long it took. She wants figures tied to what each case really used.

In the `/claude-api hillclimb` eval loop, the per-round status table has two money columns, `$/run` and `spend`. Both come from a value named `cost_usd`. Where that value comes from depends on the tooling available. When the full report viewer is on disk, it derives `cost_usd`. Otherwise `cost_usd` is computed from each result row's `model` × `usage`, meaning the model recorded for that case and the usage recorded with it. So if she has only the lite report, the cost still gets worked out row by row from those two fields, and the results fill the `$/run` and `spend` columns of the markdown table.